**From a weekend idea to nearby trails**

On a Thursday night, a nurse named Priya tells Claude she has Saturday off and would like to go hiking. Her usual routine is to chat about the idea, then leave the conversation and search for routes herself.

If Priya has connected AllTrails to Claude, she can skip that second step. Claude pays attention to the subject of the conversation, and when a connected app (an outside app linked to Claude) matches it, Claude suggests the app right in the thread. Her question about a weekend hike can lead Claude to pull up trails nearby, even though she never mentioned AllTrails. Instacart behaves similarly: with it connected, asking for help putting together a post-hike dinner can prompt Claude to start building a cart. Before any purchase is finalized, Claude checks with her and she confirms the details.